A name, a description and metadata are the values a developer can supply when making a new container for cross-session memory in Claude Managed Agents (beta). They are sent as `name`, `description` and `metadata`. The container is called a memory store, it is scoped to the workspace, and the operation that produces it is CreateMemoryStore. Memory store endpoints take `agent-memory-2026-07-22` as their `anthropic-beta` value instead of `managed-agents-2026-04-01`, and sending both gives a 400.

```http
POST /v1/memory_stores
anthropic-beta: agent-memory-2026-07-22
```